Checking on a session and rejoining one look like separate tasks, yet in Java both read the same event list from Claude Managed Agents (beta). A polling client loops over the list to inspect each event. A client that reconnects mid-session opens its stream, then loops over the list to record event ids, which lets it drop duplicates while following live events. What differs is the loop body. The call behind both tasks is this one from the Anthropic Java SDK:

```java
client.beta().sessions().events().list(session.id()).autoPager()
```